Sensor readings from a vineyard feed a Go program that launches an agent to tidy the data files, and its author cannot see where a tool's name goes when adjusting one tool. In the Go SDK for Claude Managed Agents, the tool is chosen by which arm of a union gets filled. Each `configs` entry (a per-tool override on `agent_toolset_20260401`) wraps a pointer to that tool's own parameter type, with the settings inside the inner braces:

```go
BetaManagedAgentsAgentToolConfigParamsUnion{OfWebFetch: &anthropic.BetaManagedAgentsWebFetchToolConfigParams{...}}
```

Eight arms match the eight built-in tools: `OfBash`, `OfRead`, `OfWrite`, `OfEdit`, `OfGlob`, `OfGrep`, `OfWebFetch` and `OfWebSearch`. To configure both web tools, the author builds two entries, one through `OfWebFetch` and one through `OfWebSearch`. Go code written when all tools shared one config type has to be updated to this form.